Three testers at a catering company try the menu-planning connector in claude.ai, and the engineer sees three different results in the `mcp-proxy` log of the Claude Enterprise MCP tunnel. Each `request completed` line with the connector's hostname in `request_host` carries the MCP server's response in `status`.

The first tester hasn't signed in yet and produces a `401`. That is normal before sign-in. The second signs in, asks Claude to use a tool, and a `200` appears at the time of the request, so the tunnel works. A `202` would mean the same. The third tester's call leaves no line at all. A missing line, or any other status for the call, means the request failed somewhere, and the engineer turns to the troubleshooting guidance for finding where the request failed.